A spreadsheet assistant spends most of a session on small requests such as renaming columns. Then the analyst asks it to find why a revenue forecast stopped adding up. The developer wants Claude to work at a different intensity for that stretch of the session, without abandoning the conversation and starting a new one.

In the Claude Messages API, a message with `role: "system"` inside the `messages` array can carry `output_config.effort`, which changes the effort level partway through a conversation. This capability is called per-message effort, and it is in beta. The app appends such a system message at the point where the hard question arrives. The message may also hold an instruction in `content`, or it may leave `content` empty and set only `output_config.effort`.